**Three small Claude Code history questions: where did account info move, which key expanded long tool output, and when did menus get vim-style keys?**

In the order you asked:

- **Account info:** version 0.2.105 (May 8, 2025) moved system and account status to the `/status` command.
- **Long tool output:** version 0.2.54 (April 2, 2025) added ctrl+r, which showed the full output of long tool results.
- **Menu keys:** version 0.2.61 (April 2, 2025) let users navigate menus with the vim-style keys j/k, or with the bash/emacs shortcuts Ctrl+n/p.

The two keyboard additions share a release date, and the move to `/status` followed about five weeks afterward.